Between the opening of a content block and its first fragment of text, a raw Claude Messages API stream can slip in an event that carries no content:

```sse
event: content_block_start
data: {"type": "content_block_start", "index": 0, "content_block": {"type": "text", "text": ""}}

event: ping
data: {"type": "ping"}

event: content_block_delta
data: {"type": "content_block_delta", "index": 0, "delta": {"type": "text_delta", "text": "Hello"}}
```

The middle event here is a `ping`. That spot is only one possibility, since such events might turn up throughout the response, and a stream may hold any number of them. A test that expects an exact total of events would be thrown off by them.